Fatima consults for two startups, and both added her to their Claude Console organizations under the same email address. She has been logging out and back in, hoping to land in the other one. The Claude Console has a menu for switching. She clicks her initials in the bottom left corner, which opens a list of all the accounts tied to the email address she is logged in with. She then selects the account she wants. A check mark indicates the active account, so she can confirm which startup's organization she is working in. This method applies to organizations tied to the same email address.